A copy editor at a telecom provider maintains the approved wording for plan fees. She learns that a chat assistant will soon explain plans to customers and asks how her exact sentences survive, given that a language model writes its own text.

For fees, disclosures, and other regulated content, Anthropic's guide to the anatomy of effective commerce agents (September 2, 2026) splits the job. The model chooses which product to disclose, and the server supplies every word from approved copy.

The seller side is locked too. The same fee fields are on the merchant agent's protected list, the fields no change may touch, so neither the consumer agent nor the merchant agent can change or paraphrase them. Evals then check the rendered strings byte for byte, which means a single altered character in her wording fails the test.